A security lead at a healthcare company wonders how an AI helper can answer insurance questions all day without seeing anyone's medical details. At Medallion, the answer is the level at which the questions are asked. Claude Tag, which brings Claude into Slack as a teammate, works at the policy level there: engineers ask about payer rules and process, not about individual patients or providers. Asking which payers require a minimum number of credentialed providers before a group can enroll is that kind of question. This keeps the workstream free of protected health information (PHI). CTO Armaan Sarkar cited PHI-free workstreams as a reason for Medallion's comfort, and Anthropic's September 14, 2026 article notes that Claude Tag isn't yet covered by Anthropic's Business Associate Agreement.